A sales rep, Hollis, hears that the company Slack has been linked to Claude and mentions it in the deals channel. The reply is a notice beginning "Claude isn't on in this channel yet."

Nothing is broken. Claude Tag, the Team and Enterprise feature that has Claude working in Slack channels, separates pairing from launch. Pairing connects the entire Slack workspace to a Claude organization, but Claude doesn't answer mentions until an Owner finishes the Launch Claude Tag step. Any mention before that point gets the notice that Hollis saw.

The fix is for the Owner to return to `claude.ai/admin-settings/claude-tag`, click **Resume setup**, select at least one public channel on the launch step, and click **Launch Claude Tag**. After launch, people can tag Claude in any channel that it has joined. An organization that wants a narrower reach can limit Claude Tag to specific channels.